**Q: I've just started using the litigation-legal plugin from Anthropic's claude-for-legal repository. When I run `/subpoena-triage`, does it finish by telling me the one thing I have to do next?**

It closes with a set of choices. The skill instructs Claude to end its output with a next-steps decision tree, meaning a short list of possible paths forward, and the format for that tree is defined in the `## Outputs` section of the plugin's CLAUDE.md. Claude is told to customize the options to whatever the triage just produced, so the branches should reflect your subpoena. The skill file assigns the choice in one line: "The tree is the output; the lawyer picks." Selecting a branch is left to the lawyer reviewing the triage.